**My `.bashrc` on the build server asks me a question at login, which I like. Could that be why Claude Desktop says commands get no input?**

It could be. When setting up an SSH remote session, Claude Desktop reports `[EXEC_NO_INPUT]` with the message `Commands on <host> get no input`, and shell startup files on the host are the first thing to check. Make sure that files such as `~/.bashrc` or `~/.zshenv` don't ask questions in non-interactive shells.

If none of your startup files asks anything, the fix belongs to the host's administrator, who has to let SSH commands receive input. Running `echo hi | ssh user@build01.corp.example.com cat` on your device, with your own user and host, prints `hi` if commands get input.